**Q: I've been writing evals for a while with string checks, but I can't code a test for things like "was this helpful?" How do I automate that?**

Use a model grader, which is another AI model that assesses the output for you. In a prompt evaluation, the model grader makes an additional API request whose job is to evaluate the original output, so each graded response involves one more call. Claude Academy's Claude with Amazon Bedrock course highlights the great flexibility of this approach and lists what it can assess: response quality, the quality of instruction following, completeness, helpfulness and safety. Your helpfulness question falls directly in that list. Keep in mind that model graders can be somewhat inconsistent, so treat them as a starting point for measurement.